**The per-thread stream as the home of a child's previews**

`GET /v1/sessions/{sid}/threads/{tid}/stream` is where a subagent's live text arrives in Claude Managed Agents (beta). A multiagent session runs each agent in its own thread, a context-isolated event stream, and previews (text delivered while the model generates it) belong to the thread that produces them. A child's deltas go out on that child's stream and are never cross-posted. The session-level stream previews the primary thread, where the coordinator works, and no parameter widens that scope to include subagents.